Facing a large hold, a materials planner would like the number of suspect parts trimmed before it appears in documents that the customer will see. The tracing records have gaps, though, and the count on file is only a floor. Two rules in the NCR contract of the claude-for-manufacturing plugin (repository anthropics/claude-plugins-official) govern how `root-cause-capa`, the skill that consumes a nonconformance report (NCR), handles this scope.

When `traceability_complete` is false, the skill carries the widened scope forward with its reasoning and never re-narrows it. When `qty_suspect_is_minimum` is true, it prints the scope as "at least N" everywhere it appears, including the 8D report and the customer pack. Both situations make the skill degrade rather than block, so the work continues, but the planner's smaller figure does not replace the wider scope and the minimum is never shown as an exact count.